# From failure to exception: the error path in the Anthropic PHP SDK

Application code does not see every failed Claude API attempt, because the Anthropic PHP SDK absorbs some of them by retrying. The path from a failure to a `catch` block passes through three questions.

The first is whether the failure qualifies for another attempt. Network-level trouble does: connection errors and timeouts are retried. Among HTTP statuses, the SDK retries 408 Request Timeout, 409 Conflict, 429 Too Many Requests and the 5xx server errors. A response can overrule its own status with the `x-should-retry` header, whose value of `true` or `false` the SDK follows instead.

The second is how long to wait. A `retry-after` header on the response fixes the delay. Otherwise the SDK falls back on a short exponential backoff, in which successive pauses lengthen.

The third is what gets thrown when the call ends in failure. Whether the SDK could not reach the API or received a 4xx or 5xx response, the exception is a subclass of `Anthropic\Core\Exceptions\APIException`. A failed or timed-out connection raises `Anthropic\Core\Exceptions\APIConnectionException`, and its `getPrevious()` method returns the lower-level exception that explains the cause, or `null` if there isn't one.

```php
use Anthropic\Core\Exceptions\APIConnectionException;

try {
    $message = $client->messages->create(
        maxTokens: 1024,
        messages: [['role' => 'user', 'content' => 'Hello, Claude']],
        model: Model::CLAUDE_OPUS_5_6,
    );
} catch (APIConnectionException $e) {
    $cause = $e->getPrevious();
    echo $cause === null ? 'Cause unavailable' : $cause->getMessage();
}
```

This snippet handles only connection problems. Catching `APIException` as well covers error responses.